**When a Claude Code subagent writes too much and hits the output token limit, I only get the tail of its answer. Is that still how it works?**

No, Claude Code 2.1.325 improved this. Before that version, a subagent cut off at the output token limit returned only the end of its answer. Now, when a subagent is cut off there, it is asked to give the whole answer again, more briefly. If you are still getting only the ending, check whether your installation is older than 2.1.325.